**Platform admin here. Can I unblock Claude Opus 5.6 data sharing myself when VPC Service Controls is in place, or does it go to Anthropic?**

It goes to Google Cloud. VPC Service Controls blocks data sharing by default, so when it protects a project that uses Claude Models on Google Cloud (Google managed), you file a support case with Google Cloud to allow data sharing.

Data sharing is the setting that meets the 30-day retention requirement for Claude Opus 5.6. Without it, requests to that model return a 403 error, unless the project is approved to use the model with zero data retention. Allowing it gives Anthropic access to your prompts to Claude Opus 5.6 and the model's responses.